**How are the files in the Zoom plugin's Windows Meeting SDK skill laid out? I'd like to know where to look before I start opening things at random.**

The `zoom-meeting-sdk-windows` skill, in the partner-built Zoom plugin of anthropics/knowledge-work-plugins, keeps `SKILL.md` at the top of `meeting-sdk/windows/` as its overview and navigation guide, with four folders beneath it. The `concepts/` folder holds core architectural patterns such as `sdk-architecture-pattern.md`. Complete working code, for instance `authentication-pattern.md` and `chat.md`, sits in `examples/`. Problem-solving guides like `windows-message-loop.md` and `build-errors.md` are in `troubleshooting/`. Reference documentation, including `interface-methods.md` and `windows-reference.md`, belongs to `references/`.